Nonconformance closure time and escape response time (measured from detection until the customer is notified) are the two metrics attached to the skill that opens both Chain 2 and Chain 5 in Claude for Manufacturing. Chain 2 goes from inspection to CAPA, or corrective and preventive action, with `root-cause-capa` fed by the first step. Chain 5 goes from supplier escape to alternate source, continuing via `root-cause-capa` into sourcing if purchased material proves to be the cause. That opening skill is `ncr-writeup`.